**Refreshing repository files copied into a project**

Files that a user brings from a GitHub repository into a project are copies in the project's folder on the device, made with that user's own sign-in to the built-in (local) GitHub connector. The capability needs Claude Desktop on third-party inference at version 20.12914.0 or later, and it is absent where an admin has `projectCoordinatorEnabled` set to `true`. To replace the copies with newer versions from the repository, the user selects **Sync now**.